**A mixed fleet of development servers**

Kwame inherited a dozen development servers, set up over the years by different people. Developers will have Claude run commands on them, and he can't tell on which ones Claude Code's sandbox works. His plan was a spreadsheet of approved machines.

SSH remote sessions in Claude Desktop on third-party (3P), version 1.40609.0 or later, give administrators two controls here. Kwame can check the sandbox status on the remote host, and he can refuse sessions on a host without a working sandbox.

The host is what matters because the Claude Code engine runs there, along with every file read, edit, shell command, and git operation. On a Linux or macOS host, the commands start as the SSH user, so Kwame should also review that user's rights, `sudo` rules included.